Half an inch is the smallest margin allowed at a slide's edge, and the space between content blocks should fall within 0.3" to 0.5". Within that range, a deck should settle on one gap, 0.3" or 0.5", and repeat it instead of varying spacing at random. Some of each slide is meant to stay empty as breathing room. These spacing rules come from `skills/pptx/SKILL.md`, the PowerPoint skill for Claude in Anthropic's anthropics/skills repository on GitHub.